# Design note: two separate sign-ins in the Claude for Government connector wizard

Adding an MCP (Model Context Protocol) server as a connector in Claude for Government can involve two kinds of sign-in. They serve different people and are handled differently.

**The administrator's sign-in for tool discovery.** The wizard attempts to list the tools that the server offers, so that the administrator can set policy on them. This probe runs from the administrator's own browser and may ask the administrator to sign in to the server. The credential serves that one probe, in the browser, and is never stored. Discovery is best-effort: a server that requires authentication or sits on a private network often can't be reached this way. A failed probe doesn't stop the setup, because tools can always be added by name on the following step.

**The members' authentication.** How members authenticate later is set by the **Authentication** choice on the Server step, and the discovery sign-in has no bearing on it. That choice is where saved details come in. **Header (shared secret)** stores a header value. **OAuth (pre-registered app)** stores no secret but takes app details: the app's client ID and, for a single-tenant Microsoft Entra app, its tenant ID and scope too.

**What happens to saved details on an edit.** An administrator changes a connector by editing it on the **Connectors** card. Switching the authentication method there clears any stored secret, along with the app details saved for **OAuth (pre-registered app)**. An administrator who moves a connector away from that method and later returns to it needs the client ID, and the Entra tenant ID and scope where they apply, at hand again.